Claude's vision capabilities let a developer place images inside the messages sent to Claude and ask for an analysis of them. As taught in the Claude Academy course on Claude with Google Cloud's Vertex AI, the range of requests includes describing what an image contains, comparing several images with one another, counting the objects that appear in a picture, and carrying out complex visual analysis tasks.